Throwing `BetaToolError` from a tool's `Run` delegate sets the error text that Claude receives from the beta tool runner in the Claude API's C# SDK. The runner, which executes tools whenever Claude calls them, converts the exception into a `tool_result` block with `is_error: true` and the content you supplied. This is the C# route to custom error content, since the runner exposes no hook for inspecting a result before sending it. Any logging of the failure belongs in the same catch block.

```csharp
catch (HttpRequestException ex)
{
    // Log here, before Claude sees the failure.
    throw new BetaToolError($"Weather service unavailable: {ex.Message}");
}
```